Amara, a release manager, launches Claude Code from a script with nobody at the keyboard:

```bash
claude -p "/goal CHANGELOG.md has an entry for every PR merged this week" --permission-mode auto
```

A background task has been running for over half an hour, and she expected Claude to be nudged about it at the 30-minute mark exactly.

The nudge is a `/goal` check-in, in which Claude Code lists the running background tasks and asks Claude to read their output and fix or stop stuck ones. One way Claude Code delivers a due check-in is at the end of the next turn that finishes with the work still running. In a non-interactive session, such as one started with `-p`, that is the only delivery route. Turns started during idle time belong to interactive sessions, so Amara's check-in waits for a turn to end. Check-ins require Claude Code v2.1.234 or later.